**Letting only a few members keep Claude Mobile apps**

Suppose a handful of people in an Enterprise organization should keep Claude Mobile apps while the rest are blocked. Put the rest in a group, assign that group a custom role carrying a restriction, and switch each of them to the Custom role on the Members page. Because a role can't loosen an organization-wide block, the organization's Mobile app restriction setting stays at No restriction.